# Pre-build checklist: automating new-hire access in a Claude Console organization

An IT team plans a CI job that prepares each new engineer's access to Claude Platform. These questions should be settled before any code is written.

**Does the plan have an API key invite the new member?** If so, revisit it. On January 7, 2027, the default changed so that API keys could no longer perform sensitive actions in a Claude Console organization. Inviting members was named as one example of such an action, so the category is not limited to invitations.

**Will the job also manage admins?** The Admin API gained the ability to manage admins on January 7, 2027. That change covered most Claude Console organizations rather than all of them, so the team confirms that its own organization is among them.

**Which credential suits code that calls Claude from each place?**

| Where the code runs | How it authenticates |
| --- | --- |
| CI, or a server with an identity provider | Workload Identity Federation |
| An engineer's own machine | Sign in with the CLI |
| Somewhere neither works, such as a tool that needs a key | Developer API key |

The welcome email should therefore tell new engineers to sign in with the CLI on their laptops instead of handing each of them a key.

**Do members own plugins that sync from Git?** A third change from January 7, 2027 belongs in the welcome email too. Git-synced updates to member-owned plugins became able to wait for their content scan, and during that wait the member kept the version they already had.